**Rollback hazards by target release: self-hosted Claude Managed Agents**

The release that you return to decides which precautions a rollback needs. The groups below are cumulative: going back to 0.16.x means applying all three.

**0.18.0 and earlier**

- *Database refusal.* These releases reject the migrated database once an agent has started a dynamic workflow run, including a run that failed. They also reject it once all of your servers have had the `skills.store` setting at the same time, even if you removed it later. A redeploy then can't succeed, and restoring the backup is the method left. To prevent a first workflow run, set `workflows.enabled` to `false`.
- *Ignored access limits.* An environment's own list of hosts has no effect, and neither do changes to what a role may do. Enforce those limits in your firewall or identity provider.
- *Custom authorization.* Your own authorization service is asked only about whole resources, never their parts. Where a rule denies only a part, deny the whole resource before rolling back.
- *PgBouncer.* The release can stall behind PgBouncer 1.26 or later in transaction mode, so leave transaction mode.

**0.17.0 and earlier**

- *Beta.* These releases can refuse the `self-hosted-2026-12-01` beta. Remove it from your clients while the clients are stopped.

**0.16.x and earlier**

- *Sessions.* After a redeploy, sessions that the new release served can fail or end, and they can lose their `/workspace` files.
- *Google Kubernetes Engine (GKE).* If your sandboxes run on GKE, go back this far only while the cluster is still on GKE 1.35. The condition holds for a redeploy and for a restore.